# How noisy are Claude API caching measurements? Two Claude Sonnet 5 cases

Agent runs vary in cost, so an effect deserves trust in proportion to how far it exceeds the spread. Two of Anthropic's prompt caching tests on Claude Sonnet 5, both with the 5-minute cache and list prices, sit at opposite ends.

**A gap far larger than the spread.** On August 18, 2026, a 20-issue triage job ran three times per placement of a 25-token status line.

| Placement | Mean (USD) | Range | Later re-run |
| --- | --- | --- | --- |
| Front of the system prompt | $4.24 | $4.12 to $4.47 | $4.28 |
| End of the newest user turn, after the last cache breakpoint | $0.59 | $0.55 to $0.61 | $0.61 |

The ranges are nowhere near each other. The front placement produced no cache reads and cost more than the same job with caching off.

**A smaller gap that needs an interval.** On August 24, 2026, a long triage agent made an effort change and added a tool, with five sessions per arm. Made mid-session, the two edits rewrote 39,000 and 60,000 cached tokens, or $0.23 USD per session in re-writes. Made together on the first request after the first compaction (the point where history is summarized), sessions cost $0.20 USD less, with a 95% confidence interval of $0.11 USD to $0.29 USD.

With five sessions, one oddity moves the mean. A mid-session run came in at $0.82 USD after Claude Sonnet 5 mis-called the search tool following compaction and got empty results. It stayed in the $0.95 USD average; excluding it gives $0.98 USD.